**Partial compaction with `/rewind` in Claude Code**

Claude Code's `/rewind` command offers a way to compact one portion of a conversation instead of all of it. Compacting means replacing messages with a summary. Start by running:

```
/rewind
```

Next, select a message in the conversation, then pick one of two options: **Summarize from here** or **Summarize up to here**. This is one of the steps you can take yourself before Claude Code's automatic compaction pass runs.